**The exception in clear confirmations**

The clear confirmation on claude.ai's Security posture page usually depends on which refusal message you got, with one exception. It applies to an attestation with the value Accepted risk or Failed on an automatic control, where a note says the attestation is not in effect because the control's check passes. Here the confirmation states that any comment saved with the attestation will be deleted and that clearing cannot be undone. It says "reason" for an accepted risk. The sentence about a comment that could not be loaded is not added.